Daniel supports a freight-tracking server built on the Model Context Protocol (MCP). When the model asks for a slow carrier lookup, his code slips a "still checking" message into the history and adds the answer afterward.

That ordering breaks a rule of MCP sampling, the feature through which a server requests model generations via the client. Every assistant message containing `ToolUseContent` blocks (the model's requests to call tools) MUST be followed, before any other message, by a user message consisting entirely of `ToolResultContent` blocks (the tools' outputs). Each tool use's `id` needs a result whose `toolUseId` has the same value, so `id: "call_abc123"` pairs with `toolUseId: "call_abc123"`. Daniel removes the interim message and appends the results directly.

As of protocol version 2026-07-28, sampling is deprecated. Existing implementations SHOULD migrate to integrating directly with LLM provider APIs, and new ones SHOULD NOT adopt it.